**Should I strip the system prompt and tools from a compaction request?**

*My agent on the Claude API has a long system prompt and several tool definitions. Since the summarize call only writes a summary, I figured I'd send bare messages. Any reason not to?*

Keep them. A request for on-demand compaction (beta header `compact-2026-09-04`, sent with `"compaction": {"type": "summarize"}`) should carry the system prompt and tools that the rest of the conversation uses. If the conversation has neither, the compaction request has neither too. The match matters on a model with preserved thinking: there, a mismatch invalidates the thinking in any turns you keep. Including tools will not cause a tool to run, because the summarization call only reads their definitions.